**Q: Can a Claude structured outputs schema require a string to be an email or a timestamp?**

Yes. Structured outputs in the Claude API, which hold Claude's output to a JSON schema, support ten string formats: `date-time`, `time`, `date`, `duration`, `email`, `hostname`, `uri`, `ipv4`, `ipv6` and `uuid`. For example:

```json
{
  "type": "object",
  "properties": {
    "contact": {"type": "string", "format": "email"},
    "created": {"type": "string", "format": "date-time"}
  },
  "required": ["contact", "created"],
  "additionalProperties": false
}
```

Formats are different from length limits. The string constraints `minLength` and `maxLength` are not supported, so a `format` is available for these fields but a length bound is not.